Reviewing a pull request at a language-exam scheduling company, a team lead wants to know exactly where the office proxy's root certificate ends up inside the container, and with what permissions. The container belongs to an MCP tunnel in Claude Enterprise whose connections a forward proxy inspects, so it must trust that proxy's certificate authority (CA).

The whole Dockerfile is four lines:

```dockerfile
# check=skip=InvalidDefaultArgInFrom
ARG IMAGE
FROM ${IMAGE}
COPY --chmod=644 forward-proxy-ca.crt /etc/ssl/certs/forward-proxy-ca.crt
```

The certificate lands at `/etc/ssl/certs/forward-proxy-ca.crt` with mode 644. The base image comes from the `IMAGE` build argument, so this one file builds either `tunnel-gateway` or `tunnel-client`. It lives in the same directory as `forward-proxy-ca.crt`. The added trust lets the forward proxy read tokens, so the team builds only the images that its inspection choice needs.